Compliance API scopes, such as `read:compliance_activities` and `read:compliance_user_data`, can span the linked organizations held by a Claude Enterprise parent organization. On a new Enterprise Admin API key, they reach all linked organizations only if the key is created at admin.claude.com. A new key created elsewhere doesn't get that reach across all of them. These scopes also work only while the Compliance API is on.